The send gate is the rule that governs supplier email in the `supplier-quote-request` skill of the Claude for Manufacturing plugin. Under it, every message to a supplier is a draft that the buyer sends from their own mailbox. That holds for the package cover, a chase, a restatement request, and an award or regret note. A yes at this gate covers only the drafts that were shown, to the suppliers they were addressed to. It does not reach a supplier added afterwards or a chase that has not been drafted yet.